**A cost-saving sentence that is sent with every request**

New prompt wording travels with each request, so an agent on the Claude API that makes ten requests per eval case pays ten times for a 150-token addition: 1,500 input tokens per case. If the predicted saving is smaller than what those tokens cost, the idea loses on paper. Running this arithmetic before committing an eval round is called pricing the instruction. It applies when a hill-climb targets cost and the candidate change is prompt text.